**Q: I tried Claude's voice mode early on and dropped it because I wanted a more capable model for harder questions. Is it stuck on the fast one?**

Not if you're on a paid plan. There, voice mode, Claude's spoken conversation feature, can run on the more capable Opus and Sonnet models in addition to Haiku, the quicker model. The model you usually use for text chat carries over as the default for voice, so your existing choice comes with you. You also aren't locked in once you start talking: when the discussion gets more complex, use the model picker to switch models mid-conversation. Choosing the model behind a voice conversation is a paid-plan setting.